**Q: Installing and uninstalling plugins in Claude: what are the steps?**

Both are done from Customize > Plugins. To install, open the Discover tab, which shows the available plugins in Claude's directory. Select the plugin you want and click "Add." The plugin is then saved to your Claude account.

To uninstall later, open the plugin and select "Remove," which takes it off your account.

While the plugin is on your account, its skills and commands are available in chat (on the web and the Chat tab in Claude Desktop), in Cowork, and in Claude Code sessions signed in with the same Claude account.